Ten pieces of information describe a role before Claude writes anything about it. Seven concern the job: its exact title, the team and function, key responsibilities, must-have qualifications, nice-to-have qualifications, location and remote policy, and compensation range. The remaining three are any existing job description or template, the offer delivery preference, and the interview process. This list of fields makes up the role intake of job-post-builder, a skill in Anthropic's Small Business plugin.